`claude plugin update` is the shell command that a Claude Code user runs to ask for a new release of a plugin from an author's own marketplace, the JSON catalog that lists it. The command refreshes the marketplace, and it installs the new copy when the plugin's version has changed. The plugin is identified as `name@marketplace`:

```bash
claude plugin update deploy-helper@your-marketplace
```